**Keeping Microsoft data out of one Claude conversation**

When one particular chat shouldn't draw on your Outlook email, calendar, or OneDrive files, you can switch off Claude's Microsoft 365 connector for that conversation without disconnecting your account. Start from the "+" button at the chat window's lower left corner and hover over "Connectors." Microsoft 365 appears in that list with a toggle, which you can also flip on when a conversation does need the connector.